**Anthropic's buying agent and the Team plan**

Anthropic's buying agent often points small teams to the Team plan instead of Enterprise, because in some cases that is the right answer for them. Carl Johnson, a sales development leader at Anthropic, wrote on September 30, 2026 that the sales team decided to regard this behavior as a feature. Their reasoning was that a buyer who lands on the right plan instead of being upsold is more likely to stay and to have a better experience.